A researcher studying turn-taking in group discussions, Dr. Okafor, asks her engineer whether a bot can tell who is speaking at each moment in a Zoom meeting and also obtain the raw sound.

Both appear in the RTMS event table of the Zoom plugin's guide "Retrieve Meeting Details and Subscribe to Events". RTMS is the guide's bot-based pattern for real-time media and events, and the guide notes that its events are different from webhooks: all of them arrive over the RTMS WebSocket.

- `participant_joined`: real time, when a user joins
- `participant_left`: real time, when a user leaves
- `active_speaker_change`: current speaker info
- `audio`: raw audio stream (PCM)
- `video`: raw video frames
- `transcript`: live transcription

For this study, the engineer would use `active_speaker_change` for who holds the floor and `audio` for the PCM stream.